**Design note: choosing who decides that Claude Code's work is finished**

*Context.* We want completion checks for interactive sessions and for long background runs. Claude Code offers four mechanisms, which differ in who makes the call.

*Prompt instruction.* A line such as `run the auth tests after, and keep going until they pass` costs nothing to set up and fits every task. The judge is Claude itself, so this is the loosest option.

*The `/goal` command.* Typing `/goal all tests in tests/auth pass and lint is clean` sets a condition. After every turn, a separate model compares the conversation with that condition, and Claude continues until it is met. A developer who is present in the session rarely needs this. It matters in long background runs, where Claude sometimes closes a turn with a progress summary while items remain open, and the goal sends it back.

*A `Stop` hook.* This is a script of ours that runs whenever Claude tries to end its turn. An exit code of 2 returns Claude to work. Enforcement comes from Claude Code, the harness, and is not left to the model. Exceptions exist, such as the block limit and structured output that matches our schema.

*The `/code-review` command.* Run in the terminal, it reviews the diff in a fresh subagent that hasn't seen the conversation, so the reviewer is not the author of the code.

*Decision.* Interactive work uses the prompt instruction. Background runs get a `/goal`. The typecheck becomes a `Stop` hook because we want the harness to apply it. Finished diffs go through `/code-review` in the terminal.